A Zoom Server-to-Server OAuth token can be requested by base64-encoding `client_id:client_secret`, sending that after `Basic` in the Authorization header, and posting `grant_type` set to `account_credentials` together with `account_id` to `https://zoom.us/oauth/token`. The Content-Type is `application/x-www-form-urlencoded`, and the token comes back in the `access_token` field.

```javascript
const response = await axios.post(
  'https://zoom.us/oauth/token',
  new URLSearchParams({
    grant_type: 'account_credentials',
    account_id: process.env.ZOOM_ACCOUNT_ID
  }),
  {
    headers: {
      'Authorization': `Basic ${credentials}`,
      'Content-Type': 'application/x-www-form-urlencoded'
    }
  }
);

return response.data.access_token;
```

Here `credentials` holds the base64 string. The Zoom plugin's WebSocket example, in its guide on retrieving meeting details and subscribing to events, wraps this request in a function called `getAccessToken`.